**Q: Calling the Claude Tag API over raw HTTP. Any special header?**

Yes. The Claude Tag API, which configures and audits Claude in Slack for Claude Enterprise organizations, is a beta. Each request has to include this value in the beta header:

```
experimental-claude-tag-2026-10-21
```

The requirement covers all requests, so reads need it as much as changes do. You only have to handle it yourself when you build the HTTP requests directly. The SDK and the `ant` CLI both send the value automatically. This Python SDK call, for instance, needs no header code:

```python
client = anthropic.Anthropic()

workspaces = client.beta.organization.claude_tag.slack_workspaces.list()
```